Twenty-one read-only tools make up what an AI agent gets for inspecting a RavenDB cluster through one Claude marketplace plugin. The read-only limit applies to the whole set, whether the agent is looking at index state, support packages or data. The plugin with these 21 tools is RavenDB, a local MCP diagnostics server.